# It depends where you run: platform and organization conditions on Claude Fable 5.2

Several steps in a migration from Claude Fable 5 to Claude Fable 5.2 carry a condition. Identify your platform and organization setup, then read the table.

| Topic | General rule on Claude Fable 5.2 | Condition |
|---|---|---|
| Computer use | `computer_20251124` returns a 400 error. Declare `computer_toolset_20260801` and adapt the agent loop. | Amazon Bedrock is the one platform without this error. |
| Replacing forced `tool_choice` | Use `{type: "auto"}`, an explicit instruction in the `user` turn and `strict: true` tools, or use JSON outputs. | With customer-managed encryption keys, strict tool use and JSON outputs are unavailable. |
| A tool call the application requires | Send the instruction in a `role: "system"` message partway through the conversation. | The platform must support mid-conversation system messages. |
| Changing effort mid-conversation | Send a per-message effort `role: "system"` message instead of altering `output_config.effort`. | The feature is in beta, and only some platforms have it. |
| Fallback after a refusal | Consider `fallbacks: "default"`. | It is in beta on the Claude API and Claude Models on Google Cloud (Anthropic managed). |

Three notes fill in the rows. Forced tool choice means `{type: "any"}` or `{type: "tool", ...}`, both of which Claude Fable 5.2 rejects with a 400 error. An organization with customer-managed encryption keys still uses `auto` and the instruction, leaves out `strict`, and checks the tool input in its own code. Effort controls how deeply the model thinks, and the per-message form changes it while preserving prompt cache hits.

Whether or not you adopt the fallback setting, handle `stop_reason: "refusal"` and read `stop_details.category`.